The mock shop has served its purpose, and a backend engineer at an electronics retailer now wants the hosted shopping agent to work with the company's real catalog and its own storage for remembered facts.

The storefront-mcp-server in anthropics/commerce-agents, the MCP server that a shopping agent on Managed Agents calls, provides `build_server` for this:

```python
from storefront_mcp_server import build_server

server = build_server(backend=MyStorefrontBackend(), memory_store=MyMemoryStore())
server.run(transport="streamable-http")
```

`MyStorefrontBackend` and `MyMemoryStore` stand for her own classes. The backend takes the `StorefrontBackend` position between the server and the retailer's systems, and the transport is streamable HTTP, which the hosted agent uses to connect. `build_server` also takes a `ShoppingAgentConfig`, which covers caps and memory settings, and a `memory_write_filter`. To see which rules the executor applies to tool calls, she can read `docs/safety.md`, which lists what it enforces.